**Three of our services call Claude server tools. Can I get one shared Python helper for paused turns?**

This function, for the Anthropic Python SDK, takes the client, query and tools as arguments. It resends with the same `tools` while `stop_reason` is `pause_turn` (the server-tool loop hit its iteration limit) and stops at `max_requests`:

```python
def handle_server_tool_conversation(client, user_query, tools, max_requests=5):
    messages = [{"role": "user", "content": user_query}]
    container_id = None

    for _ in range(max_requests):
        response = client.messages.create(
            model="claude-opus-5-6",
            max_tokens=4096,
            messages=messages,
            tools=tools,
            container=container_id,
        )
        if response.stop_reason != "pause_turn":
            return response
        messages.append({"role": "assistant", "content": response.content})
        if response.container:
            container_id = response.container.id

    return response
```

For code execution, pass `[{"type": "code_execution_20250825", "name": "code_execution"}]` as `tools`. The return value can still be paused if the cap runs out. Requests that enable Resumable Messages (beta) need the resumption token instead.